A workload may call for a secure place for Claude to run, with preinstalled packages and a network connection, and without the team hosting anything. Claude Managed Agents (beta) meets that need through the environment, which configures where a session, the running instance of an agent, does its work. The environment option that provides these things is the Anthropic-managed cloud sandbox.